**Accumulator helper and `delta.index`**

The accumulator helper ships with every Claude SDK that supports event deltas, the live text previews of Claude Managed Agents (beta). Its job is the content-block `index` bookkeeping, spelled `Index` in C# and Go. An `event_start` announces an upcoming `agent.message`, and each `event_delta` after it names the content block it extends in `delta.index`. The helper takes care of tracking those index values as the preview grows. What it builds is a best-effort display aid, and the buffered `agent.message` remains the authoritative record.